**Decision guide: what to ask Claude next about an exercise routine**

Claude in the desktop app on a Mac can research exercises and save a routine to Apple Notes through the "Read and Write Apple Notes" desktop extension. After the routine exists, the next request depends on what you need.

**You haven't started the routine yet.** Take it to your doctor or physical therapist first, above all if it deals with injury recovery or pain management. They can confirm that the exercises are appropriate for your condition, suggest modifications based on their assessment, and warn you about movements to avoid.

**You want to see whether you're improving.** Ask Claude for an Excel progress tracker. Request columns for date, sets and reps per exercise, pain level before and after on a 1-10 scale, notes and modifications, plus a summary sheet with weekly totals and trends. It helps reveal patterns and is easy to share with a physical therapist.

**You want to understand why it hurts.** Ask Claude to research the biomechanics of the injury. It can describe the structures involved and match each exercise to the part of the problem it addresses.

**The routine has become too easy.** Ask Claude to progress the difficulty with harder variations, more resistance or additional exercises.

**An exercise isn't working.** Ask Claude to swap it.

**You've had a setback.** Ask Claude to scale the routine back.

In every branch, Claude's research is a starting point for discussion with your healthcare team and does not replace professional guidance. A revised routine for an injury or for pain should be shown to a doctor or physical therapist before you begin it.